**First time operating self-hosted Claude Managed Agents. If an upgrade goes badly, what are my actual options for getting back to what we ran before?**

There are two, and the old release's reaction to your database decides between them. An upgrade migrates the database, and that migration can't be reversed.

- **Redeploy** the old release when it accepts the migrated database. Every record stays.
- **Restore** your database backup when the old release refuses the migrated database. Everything written since the backup started is lost.

Note that the loss in a restore is measured from the moment the backup started, so any sessions or other records written after that moment are gone.